**Writing a design doc. How many ways are there to move a declined Claude API request to a backup model, and how do I choose?**

Three, and the choice depends on where you want the retry to live after a refusal (a response with `stop_reason` set to `refusal`).

| Option | Pick it when | Beta? |
| --- | --- | --- |
| Server-side fallback | The API should retry within a single request | Yes |
| Client-side fallback | You use the SDK and want a single setting on the client | Yes |
| Your own retry | You need custom logic | Code you write |

Note the cost of each in the doc. Server-side fallback accepts only permitted models. Client-side fallback issues another request for each retry. With your own retry, you maintain the code and redeem fallback credit to avoid paying for a second cache write.